**VSDK_CloudRecording and VSDK_RTMSDemo**

VSDK_CloudRecording and VSDK_RTMSDemo are two sample applications for the Zoom Video SDK on Windows. The Zoom plugin's Video SDK Windows samples reference, kept in the `partner-built/zoom-plugin` folder of the `anthropics/knowledge-work-plugins` repository, groups them together under the heading "Recording & Streaming". VSDK_CloudRecording covers Zoom cloud recording, and its key feature is given as starting and stopping a cloud recording. VSDK_RTMSDemo is described in that reference as "Real-time messaging service". These two samples make up the whole of that category.